Jun administers developer tools for a small software firm and reviews each plugin before colleagues add it. One question on his checklist is whether a plugin runs anything around the moments when a tool is called, and at which points.

For Agentforce ADLC, the plugin in the Claude marketplace that covers the Agentforce Agent Development Life Cycle, the answer is yes. It includes two hooks, each tied to a point relative to a tool call:

- `PreToolUse` runs before a tool call.
- `PostToolUse` runs after a tool call.

Jun can record that Agentforce ADLC has a hook on each side of a tool call, one ahead of it and one following it. These two hooks come alongside the seven skills and four agents that the plugin also includes.